# Comparison: three places where Claude for Manufacturing keeps a single version

The house style file of the Claude for Manufacturing plugin, `shared/artifact-style.md`, includes a "what not to do" list. Three of its rules fix where something lives and forbid a second or reworked version.

| Item | Where it lives | What a skill must not do |
|---|---|---|
| A published dashboard | At its URL, which the run reports | Paste it into the conversation as well |
| The format of a controlled document | The plant's or the customer's template | Restyle it in the house look |
| CSS and component detail | `shared/artifact-style.md` | Let it grow the skill's SKILL.md file |

The dashboard rule concerns the run's reply. The plugin's two live dashboards, Operations and the Quality Register, are published to the user's Claude artifact store and updated in place, and after publishing the user receives the address.

Controlled documents are outputs whose shape is specific to a plant or a customer. The rule names an NCR (nonconformance report), an 8D, a quote and a supplier RFQ package. An 8D, for example, goes from a quality manager to a customer against a contractual format, so house styling would be wrong for it.

The third rule is aimed at skill instructions. A skill's delivery step is limited to one line: "Render the report using the house artifact style." That line links to the shared file by a path relative to the skill's own folder and names the components in use.